File checks, the Inference hooks feature that lets an organization's AI security server allow or deny files that members upload on claude.ai, are a beta feature. The beta is for Claude Enterprise organizations, but it doesn't extend to all of them. Some organizations can't use file checks, and those on a HIPAA-ready Enterprise plan are one example.